**Do local and remote session transcript endpoints in the Compliance API follow the same rate limits? I'd been treating them as interchangeable.**

They differ in one respect. Both count toward the Compliance API's shared limit of 600 requests per minute per parent organization, which covers every key, every linked organization and every `/v1/compliance/*` endpoint. The remote session endpoints then carry a second request budget on top of that limit, while the local session endpoints do not.

In practice, a job that reads remote sessions has two budgets to respect, so staying under 600 requests per minute is not the whole check. A job that reads only local sessions has just the shared limit. Either way, handle `429 Too Many Requests` according to its response headers and retry contract.